When a ski resort's guest assistant gives an odd answer, its developer wants to know which tools the lift-status and lesson-booking servers offered at that moment. A home-made script polls both servers separately and saves the output.

The MCP connector (beta) on the Claude Messages API already reports this. With `mcp-client-2026-09-15` or `mcp-client-2026-11-21` as the beta header, the response begins with `mcp_tool_listing` blocks that record what each Model Context Protocol server returned:

```json
{
  "type": "mcp_tool_listing",
  "mcp_server_name": "example-mcp",
  "tools": [
    {
      "name": "echo",
      "description": "Returns the text it receives.",
      "input_schema": {
        "type": "object",
        "properties": { "text": { "type": "string" } },
        "required": ["text"]
      }
    }
  ]
}
```

There is one block per server that the API asked while producing that response. If it asked both resort servers, two blocks appear. A server it didn't ask, such as one with a pinned list, contributes none. Logging these blocks can replace the polling script.